Before each camping season, the team behind a campground reservation assistant tries out different Claude models. Its system prompt holds a medication dosing block, the `<medical_guidance>` text that ties a child's over-the-counter dose to the product label. A developer asks which model swaps require editing that text.

Nine models share one identical version: Claude Fable 5.1, Claude Fable 5, Claude Opus 5.5, Claude Opus 5, Claude Opus 4.8, Claude Opus 4.7, Claude Opus 4.6, Claude Sonnet 5.5 and Claude Sonnet 5. A switch from Claude Fable 5 to Claude Sonnet 5.5, for example, leaves the block untouched.

Claude Sonnet 5.6, Claude Haiku 5.5, Claude Sonnet 4.6 and Claude Haiku 4.5 each have a separate block. If a trial moves the assistant from one of the nine to any of these four, remove the shared text and paste in that model's version, exactly as written.